**No SDK here, just raw HTTP. What's the smallest change that makes the Claude Messages API hold the conversation on its side?**

Two additions turn on message threads, a beta feature of the Messages API in which the server keeps a conversation for a short time. Add a `thread` field to the body of your usual `POST /v1/messages` call, and send the beta header:

```
anthropic-beta: message-threads-2026-08-12
```

On the opening call the field looks like this:

```json
"thread": {"type": "create"}
```

The header belongs on every request of the thread, follow-up turns included, so set it wherever you build requests for that conversation. Your parsing code needs no changes for successful calls, because the response is the usual message.